`enabled` is the setting behind both ways of limiting built-in tools in Claude Managed Agents (beta). In the first, the toolset `agent_toolset_20260401` stays fully on and each unwanted tool gets `enabled: false` in its `configs` entry. In the second, `default_config.enabled` is `false` and each needed tool gets `enabled: true`.

Everything except `bash`:

```json
{
  "type": "agent_toolset_20260401",
  "configs": [{ "name": "bash", "enabled": false }]
}
```

Nothing except `read`:

```json
{
  "type": "agent_toolset_20260401",
  "default_config": { "enabled": false },
  "configs": [{ "name": "read", "enabled": true }]
}
```